`get_screenshot` is one of the tools of the Figma MCP server, the Figma connector in the Claude marketplace. According to the connector's listing, the tool is currently limited when it is called in Claude and Claude Code: it returns a description of screenshots in Figma. Alongside this note, the listing points readers to Figma's developer terms at https://www.figma.com/legal/developer-terms/.